**Reviewing a pull request that sets effort to `xhigh`. I read that as "extra max." Is it the top of the scale?**

No, `max` ranks above it. Anthropic added the `xhigh` effort level on Claude Opus 4.7 on April 16, 2026, and placed it between `high` and `max`.

To judge whether the pull request makes sense, look at the workload. `xhigh` was tuned for long-running agentic and coding tasks, meaning those over 30 minutes, with token budgets in the millions. A lengthy autonomous refactor on Claude Opus 4.7 fits that description. No beta header was required, so its absence from the diff is not a bug.